Whether organizations may set their own value is a question that a Claude for Government tenant admin has to answer when setting certain values for the first time. Release 2026.10.14.1 made this choice required for three settings on the tenant Config page: **Telemetry endpoint**, **Telemetry headers** and **Connectors**. For **Connectors**, the choice itself was new in that release.